**How to check and repair the connection in the Wingspan plugin for Claude**

The Wingspan plugin for Claude lets a user ask about the contractors a company pays through Wingspan. It includes a Wingspan connector, whose destination is api.wingspan.app. Two of the plugin's components concern that connection: connect, which checks it, and troubleshooting-connection, which diagnoses problems with it.

**Step 1. Run connect after installing the plugin.** The connect component checks the Wingspan connection and reports who it is signed in as. Read the identity it reports and compare it with the account you intended to use.

**Step 2. Run connect again after re-authorizing.** Re-authorization is the second occasion that the component's description names, and the report again tells you who is signed in.

**Step 3. Use connect whenever you want confirmation.** The check is not limited to setup. It is also meant for any moment when you want to confirm that Claude is reading the right Wingspan account.

**Step 4. Turn to troubleshooting-connection when something goes wrong.** This component diagnoses Wingspan connection and permission problems. Its description gives examples of when it applies, including these two:

- A Wingspan tool returns an authentication error or a permission error.
- The tools report nothing at all.

The second case has no error message, and an empty result is still listed as a reason to use the component.

To choose between the two, ask whether you have a symptom. With no symptom and a wish to see who is signed in, run connect. With an authentication error, a permission error or silence from the tools, use troubleshooting-connection.